**`drop_block_probe.py` exit 0, 1, 2 and `prefix_diff.py` exit 1**

`drop_block_probe.py` ends with status 0 when no conversation broke, 1 when a conversation was inconclusive, and 2 when one or more broke; the numbers are not a severity scale. `prefix_diff.py`, which compares consecutive requests, ends with 1 on any mismatch or chain break. Both Python scripts test preserved thinking, the Claude API check that replayed thinking blocks match their conversation on models such as Claude Mythos 5.2. CI should react to any status other than zero.